**Protecting sensitive source channels from posts by the daily-brief agent**

A single Slack bot that both reads and writes can post in any channel it has joined, which matters if the channels feeding Anthropic's daily-brief agent (a Claude Managed Agents quickstart) are sensitive. The README's remedy for that case is to separate reading from posting. Sources are read with a read-only app, while posting goes through an app with `chat:write` whose only invitation is to the destination channel. The result is a pair of Slack apps kept as two vault credentials.